**What does Tasklet mean by "Cloud Agent OS"?**

"Cloud Agent OS" is CEO Andrew Lee's name for Tasklet's longer-term vision, as described in Anthropic's case study. It would be a primary workspace where business users consume other software through agents rather than switching between interfaces. At the time of the case study, Tasklet's near-term work included team workspaces, shared agents, and faster and cheaper computer use, the capability in which Claude navigates a web interface through a browser. The roadmap rested on the bet that started the company: that every model improvement from Anthropic makes the product better without a rewrite.